Of the four Claude Console workspaces at a hiking-trail guide publisher, the engineer on call cares about one: the workspace behind the live route describer. She wants its traces in her monitoring tool and has no use for prompt text there, only the basic record of each request.

Two settings on a destination in Claude Platform's OpenTelemetry export handle this. A destination is the configuration that points the Claude API at an observability platform's OTLP endpoint.

**Workspaces** decides whose spans the destination receives, with the options **All**, **Selected**, and **All except**. **Selected** suits her, with the live workspace chosen; **All except** would work by leaving out the other three.

**Span content**, in the **Traces** section, offers **Metadata only** or **Full content**. She picks **Metadata only**. Adding or changing these settings takes the admin role, while the developer role can view them.